**Having Claude brief another Claude Code session**

After finishing some work in one Claude Code session, you can get a second session up to speed without drafting the summary yourself. A plain-language request is enough:

```text
Explain what we just did to the session working on the payments API
```

The prompt leaves the content to Claude, which writes the text, and what it sends can differ from one time to the next. This is how you prompt cross-session messaging, supported from Claude Code v2.1.224 on macOS and Linux and from v2.1.234 on native Windows.